The IP allowlist, WebSocket upgrades and Tenant Restrictions are items to check when the tunnel client of a Claude Enterprise MCP tunnel logs `HTTP 403 Forbidden`. For the IP allowlist, ask an Owner to add any egress address that's missing. If traffic passes through a forward proxy, that proxy must allow WebSocket upgrades, and any Tenant Restrictions list on it must include the organization that the tunnel belongs to.